**Trust bootstrap-delivered settings** is a switch in Claude Desktop's configuration window, corresponding to the `trustBootstrapDelivery` key. It shows up after the **Bootstrap config URL** field, which holds the Claude for Government address, has a value. Leave it off. When it is on, the app trusts everything the Claude for Government host delivers without asking, including connectors and helper scripts that run on the device. Claude Desktop extends that same trust when machine-wide device management supplies the bootstrap address. Anyone who turns the switch on should first confirm the address is on their Claude for Government host.